A colleague mentions that their dental-lab company was approved months ago to host Claude agents on its own cluster. The new hire assigned to the crown-order tracking agent still can't find anything to download.

The Helm charts and Dockerfiles for self-hosted Claude Managed Agents come in a release archive, and access to it is restricted. Someone who belongs to a Claude Console organization that already has access should sign in at https://platform.claude.com and switch to that organization. That is the new hire's route. A company without access requests it from its Anthropic account team.

Once the archive is downloaded, extract it and stay in its top directory. Every command of the Kubernetes install runs from there, since the commands use relative paths such as `kubernetes/server/Dockerfile` and `kubernetes/server/chart`.